**The satellite pass arrives after the old messages are gone**

An Earth-observation assistant orders a new satellite capture through an async tool, and delivery takes hours. Meanwhile, threshold compaction on Claude's Messages API (beta header `compact-2026-01-12`) summarizes the chat into a `compaction` block, and the app discards everything before it. Posting the imagery result returns the `unexpected tool_use_id` error.

The call was running at the block: its latest `tool_result` had `status: "running"`. Without the original messages, the API can't pair later `tool_result` blocks with the call.

Pass the block back as usual and keep all the original messages ahead of it. Delivery of the image isn't the moment to delete them; they stay even after the call ends. They can go once a later `compaction` block has a summary and no call was running at it, and then every message before that later block may be dropped.